**Q: How much state does a Python function need to answer one turn of Claude browser use calls correctly?**

A results list and one boolean. This Python SDK pattern for `browser_toolset_20260801` assumes `handle_browser_action(name, tool_input)` is your dispatcher, which returns result content or raises:

```python
NOT_EXECUTED = "Not executed: an earlier action in this turn failed."


def process_tool_calls(response: Message) -> list[ToolResultBlockParam]:
    tool_results: list[ToolResultBlockParam] = []
    failed = False
    for block in response.content:
        if block.type != "tool_use" or block.toolset_name != "browser":
            continue
        result: ToolResultBlockParam = {
            "type": "tool_result",
            "tool_use_id": block.id,
            "toolset_name": "browser",
        }
        if failed:
            result["content"] = NOT_EXECUTED
            result["is_error"] = True
        else:
            try:
                result["content"] = handle_browser_action(block.name, block.input)
            except Exception as err:
                result["content"] = f"Error: {err}"
                result["is_error"] = True
                failed = True
        tool_results.append(result)
    return tool_results
```

The append sits outside the branches, so every browser call gets a result. The `continue` assumes only the browser toolset is declared; route other tools there if you add any.